**From experience, when Claude Code's fullscreen mode crashes on launch it just keeps launching fullscreen again. Is that still how it works?**

That describes older releases. Before v2.1.236, Claude Code went on starting sessions in fullscreen rendering even after a failed start. From v2.1.236, a fullscreen session that crashes before it has started successfully causes the next session to open in the classic renderer.

After one failure, Claude Code uses the classic renderer for that session and retries fullscreen in the following one. After two, it stays classic until you update Claude Code or run `/tui fullscreen`. Setting `CLAUDE_CODE_NO_FLICKER=1` is an exception, since such a session renders fullscreen despite a failed start. Fullscreen rendering remains a research preview.